**I'm an IT admin setting up Claude Desktop for our agency. What address do I give it so it talks to Claude for Government instead of claude.ai?**

Claude Desktop reads that address from a setting named `bootstrapUrl`. Build the value from your Claude for Government host plus one fixed path, `/gateway-api/user/bootstrap`:

```text
https://<claude-for-government-host>/gateway-api/user/bootstrap
```

Replace only the host placeholder, because the path is fixed. A common shortcut is to enter just the domain and expect the app to work out the rest, but Claude Desktop takes the address exactly as you type it, so the entire path has to be part of the value.